Nobody has told Priya, a curriculum developer, whether she should mention that Claude helped her outline a new unit on fractions. She asked two colleagues and got two different answers, so she has been saying nothing.

The mixed answers make sense, because AI use in professional work is becoming common while the norms around disclosing it are still forming. The direction is visible, though. In many fields, and especially in regulated industries such as life sciences, finance, and education, transparency about AI involvement is increasingly expected or required. Priya works in one of those fields.

An AI diligence statement lets her be open without waiting for the norms to settle. This is a short acknowledgment of AI's role plus a commitment to take responsibility for the output. Hers would state that Claude drafted the outline, describe how she reviewed and revised it, and affirm that she stands behind the unit.